**Turning off Chat for members who have Cowork**

A Claude for Government admin who switches off **Chat in Claude Desktop** or **Advanced file analysis in Chat** will see no result for members with Cowork, provided they run Claude Desktop 4.29.0 or later. This has a start date of November 10, 2026. Release 2026.11.05.1 announced it to admins through a notice in the Admin Console, placed on the **Claude Desktop home** setting.